Anthropic's internal defect-search benchmark tests work larger than one context window. It runs on Claude Managed Agents over about 22 million tokens of Python package source, cut into 201 parts and seeded with 130 planted defects. Two ways of dividing the job were compared. In the first, a single model ran one session per part, and each session received the findings so far. In the second, an orchestrator (a coordinating agent) called a subagent once for each part. Whichever shape was used, a final session without subagents assembled the findings.